**Giving Claude direct access to Sentry**

Each time production breaks, Lucía copies stack traces out of Sentry and pastes them into Claude Code. She maintains a ticketing app alone, and the copying eats time she would rather spend on the fix.

Sentry has a remote MCP server, a connection through the Model Context Protocol that lets Claude Code read and act on the system directly. It signs in with OAuth, and setup takes two steps. In her shell she adds the server:

```bash
claude mcp add --transport http sentry https://mcp.sentry.dev/mcp
```

Then, at the Claude Code prompt, she opens her list of servers:

```text
/mcp
```

She follows the steps in her browser to log in. If she had already added `sentry` at the same scope, she would skip the first step, because repeating it fails with `MCP server sentry already exists in local config`.